A manufacturer labels one group of Claude projects `R&D Lab`. A developer who assembles report URLs in a shell script finds that the ampersand and the space don't survive in the query string.

In the Usage and Cost Analytics API's project tag reports (beta, header `analytics-usage-cost-2026-08-24`), a tag is a key with a value, and both travel in the URL when filtering. In a URL written by hand, a value that has spaces or other special characters, such as `+` or `&`, must be URL-encoded:

```
tags[claude_project][division][]=R%26D%20Lab
```

A `+` or `=` in a key needs URL-encoding as well.

Manual encoding belongs only in hand-written URLs. If the developer moves the script to the SDK or the `ant` CLI, those tools encode keys and values themselves, so `tags` (CLI `--tags`) receives the plain text:

```json
{"claude_project": {"division": ["R&D Lab"]}}
```